**Q: I assumed I'd have to ask Claude for Manufacturing separately whether my design choice holds up under different weightings. Is that an extra request?**

No extra request is needed. The plugin's `trade-study-report` skill, which ranks design options against criteria, runs a sensitivity analysis every time, whether or not anyone asks. That analysis shows three things: where the winner flips, which criterion the decision actually rests on, and whether some option never wins under any plausible weighting.

The skill also writes a memo. It names the options that were ruled out and explains why, and it lists the risks that remain open even in the option it recommends. You can still ask "how sensitive is this decision to the weighting?", which is one of the phrases that invokes the skill.